An empty fallback list turns the client-side fallback middleware off. The fallback list holds the models on which the SDK retries a refused Claude request, and client-side fallback is a beta feature of Claude Platform. When the list has no entries, refusals are not retried at all, even if the request uses the beta Messages method such as `client.beta.messages.create`.